The Claude Enterprise IP allowlist (beta) covers Claude Code when users sign in with their Claude account. A user whose public IP address is outside the organization's allowed ranges is blocked there, and Claude Code displays a 403 API error with this message:

```
Your IP address isn't in this organization's allowed range.
```